**Q: I need Claude to return JSON in a particular shape, and later a long report with a fixed layout. Are prompt examples only for simple labeling tasks, or do they help here too?**

They help here, and this is one of the places where they matter most. Examples are especially valuable when Claude has to produce structured output such as JSON objects or detailed reports. Instead of only describing the format in prose, your prompt can show exactly what good output looks like.

Write a sample input and wrap it in `<sample_input>` XML tags. Then write the finished JSON object or report that you would want for that input and wrap it in `<ideal_output>` tags. Introduce the pair with a clear line such as "Here is an example input with an ideal response".